# How to write a basic interactive setup command for Claude Code

This procedure follows the basic interactive command template in the command-development skill of the plugin-dev plugin. The result is a slash command, written in Markdown, that interviews the user with AskUserQuestion (the tool for asking structured questions during execution) and saves the answers.

**Declare the tools.** List AskUserQuestion in the `allowed-tools` frontmatter field next to the other tool the command needs, which here is Write:

```markdown
---
description: Interactive setup command
allowed-tools: AskUserQuestion, Write
---
```

**Step 1: Gather configuration.** Spell out every question in the command's Markdown, giving its header, question text, options and any multiSelect setting. The template asks about deployment target, environment strategy and features. Its third question reads:

```markdown
**Question 3 - Features to enable:**
- header: "Features"
- question: "Which features do you want to enable?"
- multiSelect: true
- options:
  - Auto-scaling (Automatic resource scaling)
  - Monitoring (Health checks and metrics)
  - CI/CD (Automated deployment pipeline)
  - Backups (Automated database backups)
```

Because `multiSelect` is true, the user can tick several features; a value of false would mean a single choice.

**Step 2: Process the answers.** Have the command parse the deployment target, set up environment-specific configuration, enable the chosen features and generate configuration files.

**Step 3: Generate the configuration file.** The template writes `.claude/plugin-name.local.md`. Answers go into YAML frontmatter fields such as `deployment_target` and `environments`, and each feature field under `features` becomes true if the user selected it. A Markdown summary headed "Plugin Configuration" follows the frontmatter.

**Step 4: Confirm.** End by telling the user that the configuration was created and what to do next.